Variables that hold batch output need different types once Java code sends a Claude Message Batch (a set of asynchronous Messages API requests) through `client.beta().messages().batches()`. On that path the Claude Java SDK adds a `Beta` prefix to the result classes, while params classes such as `BatchCreateParams` keep their names. A variable formerly typed `MessageBatch` becomes `BetaMessageBatch`, and per-request results formerly typed `MessageBatchIndividualResponse` become `BetaMessageBatchIndividualResponse`.

```java
// params is a com.anthropic.models.beta.messages.batches.BatchCreateParams
BetaMessageBatch batch = client.beta().messages().batches().create(params);
```